The Autodesk Fusion connector is one of four connectors in Claude for Manufacturing, Anthropic's plugin for manufacturers. With it, an engineer can have Claude generate design variations from an existing model, score them against the engineer's targets and draft a decision memo. Anthropic says this lets engineers compare more design options before choosing one.